**I copied my old config over from the cookbook road trip planner into the quickstarts one, `.env.local` and all, with my `ROADTRIP_PLANNER_` variables in it. What do I need to change?**

Change both the file and the variable names. The road trip planner in anthropics/claude-quickstarts reads its configuration from `.env`, not `.env.local`. It also names its resource IDs with a `CLAUDE_` prefix, so the pattern is `CLAUDE_*` rather than `ROADTRIP_PLANNER_*`. Two examples are `CLAUDE_VAULT_ID` and `CLAUDE_AGENT_ID`. The `.env.local` file and the `ROADTRIP_PLANNER_*` names belonged to the earlier version of this Claude Managed Agents example, which lived in anthropics/claude-cookbooks before the move.